`does not support async tools` is part of an error message from Claude Managed Agents (beta, header `managed-agents-2026-04-01`). It appears during session creation with status 400 and error code `async_tools_unsupported`. The message names a model, and that model lacks support for async tools. There are two fixes: choose a model that supports async tools, or omit the `async_tools` field (`asyncTools` in Java and PHP, `AsyncTools` in C# and Go).